The Default Workspace governs how customer-managed encryption keys (CMEK) treat organization webhooks (beta) on Claude Platform. If that workspace uses a key, the key encrypts each endpoint's name, description, and signing secret. Every other field, including endpoint URLs and event types, is under Anthropic's key. The webhooks stay available on the Claude API, with one risk: while Anthropic can't use the Default Workspace's key, endpoints that depend on it lose their events.